**Why a profile mix-up can charge the wrong customer by default**

A bug in your code names one customer's user profile on another customer's request, and the charge can go to the wrong organization. Linked billing, in the Claude Platform OAuth beta, allows this by default because the operator service account needs no customer access token, current or expired. Naming the profile and putting `bill_to: "user_profile"` in `billing_policy` is how it bills a linked customer. This default mode is called operator-only authentication.